**How to Turn On Sensitivity Label Blocking in Claude**

On the Claude Enterprise plan, sensitivity label blocking stops Claude from reading files and email that carry Microsoft Purview sensitivity labels the organization has chosen to block. It works on a best-effort basis and doesn't cover all files or surfaces, so Anthropic says it shouldn't stand in for the organization's own access controls.

1. **Check eligibility.** Some organizations can't use the feature, including those that have enabled HIPAA. The Help Center article says who can't use it and also covers setup and what isn't checked.

2. **Have an Owner open the setting.** Blocking is off by default. An Owner enables it under Organization settings > Data and privacy > Blocked sensitivity labels.

3. **Choose the labels.** The organization picks the Microsoft Purview sensitivity labels to block. Claude then won't read files and email with those labels in the Microsoft 365 connector. It also won't read them in Claude for Word, Excel, PowerPoint, and Outlook when members sign in with an account in the organization's Claude organization.

4. **Account for everyone affected.** Once enabled, the setting reaches every person who uses the Microsoft 365 connector with an account from the organization's Microsoft tenant. That group includes people who are outside the organization's Claude organization.